**Q: I look after one Team organization and one Enterprise organization. Is Claude Data switched on out of the box in both, betas included?**

The defaults differ by plan. On a Team plan, Claude Data is on by default, and so are its two beta features: certified queries (queries your data team has approved) and live sharing (letting colleagues see results from your data connections).

On an Enterprise plan, Claude Data turns on by default on November 20, 2026. The exception is an organization where an owner has already saved a setting, in which case that default switch-on doesn't apply. Both beta features, certified queries and live sharing, are off by default on Enterprise.